A logistics company runs a home-built shipment tracker alongside Snowflake and Jira. Its operations director, Hana, has two doubts about giving Claude access from Slack: whether an in-house system is eligible at all, and where to begin among so many tools.

Claude Tag connectors, which give Claude its own credential for a tool, answer the first doubt simply: any service with an HTTP API can be added, so the tracker qualifies if it exposes one. For the second, six categories cover most of the work that teams give Claude: knowledge and docs, code, data warehouse, monitoring, issue tracking, and go-to-market. An admin should start with the categories that match what the teams already do. Hana's staff spend their days on data questions and tickets, so the data warehouse (Snowflake) and issue tracking (Jira) are her natural first two.